A real estate agent reviews the listing deck that Claude just built and types "Add a fourth slide." The Go app should continue where the first request left off. On the Claude Messages API, that means reusing the container that holds the Agent Skills. In the Go SDK (non-beta), send `OfContainers` again with the container's `ID` beside the same `Skills`. Repeat the code execution tool, and send the history, including `response.ToParam()`, before the new user message.

```go
next := anthropic.MessageNewParams{
    Model:     "claude-opus-5-6",
    MaxTokens: 16000,
    Container: anthropic.MessageCreateParamsContainerUnion{
        OfContainers: &anthropic.ContainerParams{Skills: skills},
    },
    Tools: []anthropic.ToolUnionParam{
        {OfCodeExecutionTool20260521: &anthropic.CodeExecutionTool20260521Param{}},
    },
    Messages: []anthropic.MessageParam{
        anthropic.NewUserMessage(anthropic.NewTextBlock("Create a 3-slide presentation on this listing")),
        response.ToParam(),
        anthropic.NewUserMessage(anthropic.NewTextBlock("Add a fourth slide")),
    },
}
if response.Container.ID != "" {
    next.Container.OfContainers.ID = anthropic.String(response.Container.ID)
}
```

`skills` and `response` come from the first request.